Pasting the API key straight into the crontab line looks like the shortest route to a working nightly code review, and a junior engineer named Priyanka is about to do exactly that on her team's server.

For the Claude Cookbook's scheduled repository reviewer, the `scheduled_review.py` script built on the Claude Agent SDK for Python, the key stays out of the crontab, because anyone who can list the crontab can read it. It goes in an environment file that the cron job sources, and the order of steps matters. First she creates the file empty and restricts it:

```bash
touch /srv/reviewer/reviewer.env && chmod 600 /srv/reviewer/reviewer.env
```

Only after that does she add the key as an `export` line:

```bash
export ANTHROPIC_API_KEY=your_key_here
```

The crontab entry then loads the file with `. ./reviewer.env` after changing into `/srv/reviewer`, so the schedule line itself carries no secret.